An agent that needs a real-time quote, a stock's price history, a financial statement or an analyst forecast can query them through the same server that offers news, EIU global macroeconomic indicators and corporate events (dividends, splits, spinoffs, IPOs). Bundled reference data called NexusCore sits alongside premium partner datasets called NexusEdge, and both can be searched and fetched. The server is the viaNexus vAST Model Context Protocol (MCP) server.